# Helm and Docker Compose side by side: writing renewed MCP tunnel certificate files

Renewing your own server certificate for an MCP tunnel in Claude Enterprise ends with placing the new `tls.crt` and `tls.key`, already checked, on each install. The method depends on how the install was deployed.

| | Helm | Docker Compose |
|---|---|---|
| Default convention | `values.yaml` and the name `mcp-tunnel` | The install's deployment directory |
| Destination | The `tunnel-tls` Secret that `serverCertSecret` names | `data/tls.crt` and `data/tls.key` |
| Run the command from | The directory with the new files | The deployment directory |

The default conventions hold unless a step says otherwise. An install with another install name uses that name wherever `mcp-tunnel` appears. Argo CD and `kubectl apply` users, Kustomize included, take the Helm column wherever their tool has no instructions of its own.

**Helm** builds the Secret as a client-side dry run and pipes it into a patch:

```bash
kubectl -n mcp-tunnel create secret generic tunnel-tls \
  --from-file=tls.crt --from-file=tls.key --dry-run=client -o yaml |
  kubectl -n mcp-tunnel patch secret tunnel-tls --patch-file /dev/stdin
```

**Docker Compose** overwrites the old files. Replace `/path/to` with the location of the new ones, and keep to `cp`, since a file swapped in by `mv` or `install` goes unseen by the proxy:

```bash
sudo cp /path/to/tls.key data/tls.key && sudo cp /path/to/tls.crt data/tls.crt
```

Success appears as `TLS certificate reloaded` in the `mcp-proxy` log. Without that line, an entry of `reload cert failed` with no later reload means that the old certificate is still served and the files need correcting. A log with no failure points to one of two causes. After `mv` or `install` on Docker Compose, create both containers again so that they start with the new files. Otherwise, verify that the files went to this install.